**Q: We mirror sessions to our own backend with the TypeScript Agent SDK. If that backend stalls while a session is resuming, will the query hang forever?**

No. The `loadTimeoutMs` option bounds the wait. It is the timeout, in milliseconds, for each `sessionStore.load()` and `sessionStore.listSubkeys()` call made during resume materialization, and it defaults to `60000`. When your adapter doesn't settle within that window, the query fails instead of hanging.

Three details matter. First, the limit applies to each call separately. Second, the option is alpha. Third, it only has an effect when `sessionStore`, the option that mirrors session transcripts to an external backend so another host can resume them, is set; otherwise the SDK ignores `loadTimeoutMs`. To fail sooner on a slow backend, pass a smaller number such as `loadTimeoutMs: 15000` next to `sessionStore`.